**Is risk detection for self-hosted Claude Managed Agents something Anthropic switches on for us, or do we do it ourselves? Our team is still evaluating the self-hosted option.**

You do it yourselves. Risk detection is turned on in the console that runs on your own server, and that console is also where you choose which agents it reviews.

Anthropic's part comes earlier, because access to self-hosted Claude Managed Agents is something you request through your Anthropic account team. If you belong to a Claude Console organization that already has access, sign in to the Claude Console at platform.claude.com and switch to that organization.